In a heated thread about a privacy workflow, one commenter posted another participant's home address and added a jab about her politics. An in-house counsel reading the thread wanted to know whether the project treated this as off limits. It does, under the Code of Conduct of Anthropic's GitHub repository anthropics/claude-for-legal, which lists five kinds of unacceptable behavior. The first is harassment, intimidation or discrimination in any form. The second is trolling, insulting or derogatory comments, and personal or political attacks. The list continues with public or private harassment, and with publishing others' private information without explicit permission. It ends with other conduct that could reasonably be considered inappropriate in a professional setting. The address, posted without her explicit permission, falls under the fourth item, and the political jab falls under the second.